To see session activity from the Claude Desktop app in your own telemetry system, send it to an OpenTelemetry collector that you run. Prompt and tool content appears only if you explicitly opt in, because the default is metadata only. Two other kinds of record can arrive. Scan results are included when skill scanning is on, and their summaries can quote the skill or plugin. Users' ratings of Claude's replies, with their typed comments, are included on version 20.3155.0 or later. This OpenTelemetry export is a feature of Claude Desktop on third-party (3P), the mode that runs on your configured inference provider.